# True or false: four claims about the advisor tool

These statements concern the Claude API's advisor tool (beta, header `advisor-tool-2026-03-01`), which lets an executor model pause and ask a higher-intelligence advisor model for guidance.

**"A reminder in the prompt ensures the advisor gets called."** False. Prompting is the fallback when `tool_choice` cannot force the call, and it offers no guarantee. Opus executors use their own prompting guidance for increasing advisor calls. Other executors use the mid-conversation nudge, a brief user message reminding the model to consult. In both cases, measure how often calls occur.

**"A stream with no `ping` events means no advisor call took place."** False. The signal is a `server_tool_use` block with `name: "advisor"`. The executor's stream pauses once that block closes with `content_block_stop`, because the advisor's sub-inference does not stream. SSE `ping` keepalives are spaced roughly 30 seconds apart, so short calls might show none.

**"Encrypted advice caches as well as plain advice."** True. The executor's prompt contains the plaintext advice whether the client received `text` or `encrypted_content`. The `advisor_tool_result` block is cacheable like any content block, and a `cache_control` breakpoint following it in a later request hits. This executor-side layer is independent of advisor-side caching.

**"The tool's `caching` field can be flipped between turns safely."** False. This field controls caching of the advisor's own transcript, and it should stay fixed for the whole conversation. Turning it off and on causes cache misses, and every flip modifies `tools`, which can make the next request return a 400 error.